Adaeze is the only security engineer at a small startup. She currently copies pull request diffs into a chat window one at a time, and she wants a command that takes a PR number and returns a review her other tools can parse.

A short shell script around Claude Code's non-interactive `claude -p` mode does it. She saves this as `review.sh`:

```bash
gh pr diff "$1" | claude -p \
  --append-system-prompt "You are a security engineer. Review for vulnerabilities." \
  --output-format json
```

Here `"$1"` stands for the first command-line argument. Running `bash review.sh 123` makes the shell substitute `123`, so the script fetches the diff for PR 123 and pipes it to Claude. `--append-system-prompt` adds the security instruction while keeping default behavior. Claude Code prints the review as JSON, with the text in the `result` field.